**Giving a batched request access to your own functions**

To let the model call a function that your application executes, a request in a Claude Message Batch has to describe that function as a client tool. The model may then emit a `tool_use` content block containing input for the function. Running the function with that input is your job, and you can choose to report the output through a `tool_result` content block. This flow holds for client tools only. The definitions that make it possible go in the optional `tools` array of the request's `params`.